Claude Code pauses its retention cleanup sweep when it can't safely tell what the retention period is, and a settings file that fails to parse or validate can cause that. An administrator can keep the sweep running despite a broken or invalid file in a lower-priority scope by fixing the period at the managed level, where the managed value pins it. The key to put in Claude Code's managed settings is `cleanupPeriodDays`.